**Does every permission rule in Claude Code change the tool list? I've been avoiding `Bash(rm *)` mid-session in case it breaks the prompt cache.**

You can add it freely. `Bash(rm *)` is a scoped deny rule, and Claude Code checks scoped deny rules, along with all allow and ask rules, at the moment Claude attempts a call. They don't alter which tools Claude sees, so the cached prefix stays intact.

An entire tool is blocked only by a deny rule matching in the tool-name position. That means a bare name such as `Bash`, its equivalent `Bash(*)`, or a tool-name glob like `"*"`. The glob `"mcp__*"` matches only MCP tools and blocks them likewise. Such rules invalidate the cache only when tool search is unavailable or disabled.